**Why an MCP address with a query string blocks the plan**

The library catalog tools at a city library consortium live at an address ending in `?branch=north`. The developer wants the self-hosted Claude Managed Agents server to obtain OAuth tokens per agent for them, using workload authorization grants (beta). That address doesn't qualify: the MCP server must use the streamable HTTP transport at an `https` URL with no query and no `%`. A URL shaped like `https://mcp.example.com/tickets` fits.

The other prerequisites for grants are:

- The latest release on every server.
- An issuer and signing key that no other deployment uses.
- An authorization server that fits, or the open-source server Keycloak with extra setup.
- An API client that points at your own server.

The consortium also can't share one issuer and signing key between two deployments.